`vault_ids` is a body parameter of Update Session (`POST /v1/sessions/{session_id}`), the beta Managed Agents endpoint in the Claude API. It is defined as an optional array of strings holding vault IDs, which match the pattern `vlt_*`, to attach to the session. The parameter is reserved for future use and not yet supported, and any request that sets it is rejected.